# Worked Example: Automating a Supplier Portal from Google Cloud

An operations team calls Claude Sonnet 5 through Google Cloud. Each week someone signs in to a supplier's web portal, fills in an order form, opens a second tab to check stock, and downloads an invoice. The team wants Claude to do this work.

**Step 1: Pick the toolset.** Every step happens in a browser, which points to the browser use tool, `browser_toolset_20260801`, launched on August 19, 2026. It is a client toolset: the team's application hosts the browser, and Claude drives it within the browser viewport instead of a whole desktop.

**Step 2: Match tasks to capabilities.** Beyond screenshot-and-click control, the toolset reads the page itself, including its accessibility tree, elements, forms, and tabs.

| Portal task | Browser use capability |
|---|---|
| Find the order button | Element references |
| Fill in the order | Form input |
| Check stock in another tab | Tab management |
| Fetch the invoice | Download reporting |
| Attach a purchase order | File upload, which is opt-in |

**Step 3: Confirm model and platform.** On August 19, 2026, the browser use and computer use toolsets became available on the Claude API for Claude Fable 5, Claude Mythos 5, Claude Opus 5, Claude Sonnet 5, and Claude Opus 4.8. Google Cloud received both on August 20, 2026, for those five models. Its requests use the same `tools` entries as the Claude API, so an entry tested on one carries over to the other.

**Step 4: Plan for desktop work.** If a later task needs a desktop application, the team would look at computer use, `computer_toolset_20260801`, which left beta on the Claude API on August 19, 2026, with batch actions (several actions in one turn).